**Q: Somebody told me CMEK on Claude Enterprise is a chat-only thing, so terminal sessions in Claude Code and the browser extension fall outside it. True?**

No, that's mistaken. Customer-managed encryption keys (CMEK) on Claude Enterprise reach well beyond chat. Your key encrypts Claude Code on the CLI, including message content, and it covers Claude in Chrome.

Three more products are on the covered list: Cowork in Claude Desktop, Office agents (Claude for Outlook is one of them), and Claude Science, which is in beta.

The Claude Code coverage named here is for the CLI. Claude Code on the web is turned off in a CMEK organization.